If one connected tool returns an error during a cross-tool search, Claude is instructed to note the failure and keep it from blocking the remaining searches. The sub-queries are all launched at once, with no waiting on one tool before querying the next, and results are recorded along with timestamps, authors, links and source type. This parallel-execution rule is step 4 of the `search` skill in Anthropic's enterprise-search plugin.